Tidy storage matters to the operations lead at a gym franchise, so he asks the vendor of his member coaching app for two destinations: one bucket for transcripts and another for everything else. The vendor's C# developer adds two separate inputs to her provisioning form.

One input is enough. The franchise has an already linked workspace on Claude Platform, tied to its user profile. When the Admin API request attaches a customer's bucket there for Enterprise Frontier Safeguards (EFS), `transcripts_storage` must be set to the same bucket as `safeguards_storage`. The field names vary by SDK:

| SDK | Fields |
|---|---|
| C#, Go | `TranscriptsStorage`, `SafeguardsStorage` |
| Java, PHP | `transcriptsStorage`, `safeguardsStorage` |

Her C# code therefore points `TranscriptsStorage` and `SafeguardsStorage` at one bucket, and turns off Anthropic Human Review in the same request.